**Google Workspace connectors and live editing**

Claude's Google Workspace connectors can be used to edit Google Docs, Sheets, and Slides live. Connectors are integrations that link the Claude apps to outside services, and these ones concern Google Workspace. The live editing covers three file types: documents in Docs, spreadsheets in Sheets, and presentations in Slides. The Claude support article "Use Google Workspace connectors" covers this capability.